A key's reach can hide a chat that still exists. If the chat belongs to an organization outside what the calling key can read, Anthropic's Compliance API reports it exactly as it reports a chat that was hard-deleted through the API or removed by retention-policy expiry. To check that the ID is right, find it in a recent `claude_chat_viewed` or `claude_chat_created` activity. When the activity is recent and the read still fails, one of those three causes applies. The shared response is a 404 `not_found_error` beginning `Chat conversation not found`.